The Microsoft Entra application registered for Claude Desktop gateway single sign-on is open to the whole tenant by default: anyone in the tenant can sign in to it. An administrator who wants to choose who can sign in restricts the app to a set of users in Entra. Microsoft describes the procedure in its guide at `https://learn.microsoft.com/entra/identity-platform/howto-restrict-your-app-to-a-set-of-users`.